Consider a research agent on the Claude API that should be summarized only between phases of its work, must keep running while the summary is written, and needs its latest turns kept with their thinking. Each of those requirements is a listed reason to pick application-requested summaries over ones the API triggers at a token threshold. The fitting beta feature is compaction on demand.